**Moving from Compose to Helm: what happens to `config.yaml`?**

*We prototyped MCP tunnels with Docker Compose and are now going to Kubernetes. Where do the proxy settings go?*

They move into your chart values. The MCP tunnel proxy, which forwards incoming tunnel requests to your MCP servers, takes its configuration from a different place in each deployment style:

| Deployment | Configuration read from |
| --- | --- |
| Compose | `/etc/mcp-gateway/config.yaml` |
| Helm | The rendered ConfigMap, populated from `gateway.config.*` |

So the fields you had in the Compose file, such as `routes`, `tunnel_domain` and `log_level`, are set under `gateway.config.*`, and Helm renders them into the ConfigMap that the proxy reads. MCP tunnels on Claude Platform are in research preview and need an access request.